**A definition, a test and a draft**

Knowing what success looks like, being able to test empirically against that definition, and having an initial prompt in hand are the starting conditions for prompt work. A reference answer in the Claude Cookbook "Retrieval augmented generation" guide's evaluation set (July 2024) lists success criteria first, empirical tests second and a first draft prompt third, as the things to have ready before improving a prompt for Claude.